**Q: Shell isn't my strong suit. What is this snippet from the claude-api skill's eval workflow doing, especially the `||` part?**

```bash
R="<base directory>/shared/evals/report"
B="$R/build-report.mjs"; [ -f "$B" ] || B="$R/build-report-lite.mjs"
node "$B" .claude/hillclimb/<flow>/
```

It picks a report builder and runs it with Node. The first line points `R` at the folder inside the skill that holds the builders. The second sets `B` to the full builder, `build-report.mjs`, and tests whether that file exists. If it doesn't, the part after `||` switches `B` to the lite builder, `build-report-lite.mjs`. The last line runs the chosen builder on your eval's flow directory to produce `report.html`. Substitute your own values for `<base directory>` (the skill's base directory, shown when the skill loads) and `<flow>` before running it.